**To rank projects by spend, do I need to sum the cost-code rows myself? And what if I care about only one project?**

The Usage and Cost Analytics API can do both for you. Start from a cost request with this grouping (Python SDK), where `cost_code` is your project tag's key:

```python
group_by=["claude_project_id", "tags.claude_project[cost_code]"]
```

Remove `tags.claude_project[cost_code]` and you get one total per project, which is what a ranking needs. Remove `claude_project_id` instead and you get one total per tag value, such as `CC-4410`. To see only the rows for a single project or a single code, add a project or project tag filter to the request.

These groupings are in beta, for Claude Enterprise organizations with access to project tags.